Overlapping spend limits in Claude Enterprise (usage-based billing) resolve in a fixed order: a member's individual spend limit applies first, then their group's spend limit. A member who has neither, and who has no seat-type default, has no spend limit of their own. That member is still bound by the organization spend limit, which caps the whole organization, and by any pooled group budget, which is a shared monthly amount for a group.